Although the API primer and llms.txt are both Claude Platform resources for AI ingestion (material made for an AI model to read), they are different kinds of document. The API primer for Claude ingestion, at https://platform.claude.com/docs/en/claude_api_primer, is a concise API guide meant for ingestion by Claude. By contrast, llms.txt, at https://platform.claude.com/llms.txt, is a documentation index optimized for large language models (LLMs).